**My plan is to split and embed my whole report every time someone asks my Claude API app a question. That's how RAG works, right?**

No, that repeats work you do ahead of time. In a retrieval-augmented generation (RAG) pipeline, three steps are preprocessing: chunking the source document, generating embeddings (numerical representations) for the chunks, and storing them in a vector database. After those finish, the system pauses and waits for a user.

The remaining steps run only when a query comes in. At that point you embed the question, search the vector database for the closest stored embeddings, and combine the question with the retrieved chunk into a prompt for Claude.